A translation workbench for subtitlers offers a dropdown of Claude Opus versions, because each translator has a favorite. The first implementation sent every label beginning with "Opus 5" to `claude-opus-5-6`, and a user who chose "Opus 5" noticed a different model name in the job log.

Each numbered Opus version has its own model ID on the Claude API, and "Opus 5" means `claude-opus-5`, not the newer `claude-opus-5-6`. An explicit lookup table of exact IDs replaces the prefix match. It also avoids constructing IDs, which causes API errors when the result is incorrect. In Python:

```python
OPUS_IDS = {
    "Opus 5.6": "claude-opus-5-6",
    "Opus 5.5": "claude-opus-5-5",
    "Opus 5": "claude-opus-5",
    "Opus 4.8": "claude-opus-4-8",
    "Opus 4.7": "claude-opus-4-7",
    "Opus 4.6": "claude-opus-4-6",
}
```